**Building once every validation has passed**

For the case where its validations all pass, a sample Claude Code plugin command does three things before asking Claude for a report on build status and any issues. It references the environment's configuration with `@${CLAUDE_PLUGIN_ROOT}/config/$1.json`, where `$1` is the environment argument and the variable points to the plugin. Then come a build and a check of that build:

```markdown
!`bash ${CLAUDE_PLUGIN_ROOT}/scripts/build.sh $1 2>&1`
!`bash ${CLAUDE_PLUGIN_ROOT}/scripts/validate-build.sh $1 2>&1`
```

The command is `build-env.md`, found among the examples of the command-development skill in the plugin-dev plugin (anthropics/claude-plugins-official).